Complex projects are the category assigned to Claude Opus 5.6 on Claude Platform, with long-running agentic coding and knowledge work as its focus. Requests name it with the ID `claude-opus-5-6`. It also serves as the default recommendation: a developer unsure which Claude model to use should start with it for most workloads. One caution applies to organizations that use zero data retention, which should check the data retention requirements before choosing Claude Opus 5.6.